**Quick curl command to list org members? And is the version header mandatory?**

This command calls the Claude API's beta List Users endpoint, `GET /v1/organizations/users`:

```bash
curl https://api.anthropic.com/v1/organizations/users \
    -H 'anthropic-version: 2026-10-21' \
    -H "Authorization: Bearer $ANTHROPIC_API_KEY"
```

The key stored in the `ANTHROPIC_API_KEY` environment variable is sent as a bearer token in the `Authorization` header. As for the version header, `anthropic-version` is optional for this endpoint, and the command above sets it to `2026-10-21`. With no query parameters, the request returns up to 20 members, the default page size. A successful call returns status 200 with JSON containing `data`, `first_id`, `last_id` and `has_more`.